A cooking-class platform switched on its recipe-scaling assistant on September 1, 2026, and the product manager asks whether token use climbed day by day in the first week. The assistant has its own Claude Platform workspace, a division of the organization with a `wrkspc_` ID, so the Usage and Cost Analytics API can report on it alone. The Python SDK call sits under `client.beta`:

```python
import anthropic

client = anthropic.Anthropic()

rows = client.beta.organization.analytics.usage.list(
    starting_at="2026-09-01T00:00:00Z",
    ending_at="2026-09-08T00:00:00Z",
    time_bucket_width="1d",
    workspace_ids=["wrkspc_01JwQvzr7rXLA5AGx3HKfFUJ"],
    group_by=["workspace_id"],
)

for row in rows:
    print(f"{row.starting_at} {row.group.workspace_id}: {row.usage.total_tokens}")
```

The two timestamps span the week, and `time_bucket_width="1d"` splits it into days. The `workspace_ids` filter keeps only the assistant's workspace. Each printed line gives the day's start from `row.starting_at`, the workspace from `row.group.workspace_id` and the token total from `row.usage.total_tokens`.